**`domain_read_only` error in the Claude Tag API**

`domain_read_only` is the error code that the Claude Tag API returns, with status `400`, when a request tries to update or delete a domain entry whose `read_only` field is `true`. A domain entry is a rule in a Bundle that allows or blocks matching requests. Reading such an entry still works, so only modification and deletion are refused. The Claude Tag API is in beta and available to Claude Enterprise organizations only.